**Saving only Claude's replies leaves a gap**

A database that holds Claude's responses but regenerates the prompt, tool list, and user turns on demand can produce a slightly different conversation each time it loads. On Claude models with preserved thinking, such differences can invalidate the reasoning that came after them, which fails the prefix check and risks a 400 error. The remedy is an exact round trip: save what went out along with what came back. To resume, make a normal next request to the Claude API with identical `system`, `tools`, and prior `messages`.